A marketing agency has moved its staff to a managed Claude Desktop deployment, and account managers ask how to bring their earlier conversation history along. They see no banner and no import actions. Luis, the IT lead, finds the cause in the defaults.

Claude Desktop v1.28929.0 (2026-08-11) added two subfields to the `claudeAiImport` managed configuration key. `claudeAiImport.enabled` is a boolean that turns history import on. Its default is `false`, and the banner and import actions stay off until it is `true`. `claudeAiImport.bannerBehavior` is an enum that sets when the import banner appears: `off` (the default), `detect`, or `show`.

Luis wants import available and advertised, so his JSON configuration sets both:

```json
{
  "claudeAiImport": {
    "enabled": true,
    "bannerBehavior": "show"
  }
}
```

Setting `enabled` alone would leave `bannerBehavior` at `off`, and setting `bannerBehavior` alone would leave import disabled.